If `web_fetch` never returns a page and `web_search` never returns a result in Claude Managed Agents, check whether the environment uses `limited` networking with no permitted hosts listed. An `allowed_hosts` setting without any hosts has exactly that effect. Turning on `allow_mcp_servers` or `allow_package_managers` does not help, since neither contributes hosts to the two web tools. The hosts must appear in `allowed_hosts`:

```json
{"networking": {"type": "limited", "allowed_hosts": ["api.example.com"]}}
```